**Preparing a bank's core systems before adopting AI**

How a bank could let a model near its production systems without risking a database-driven outage was the question one South African bank had to answer before running its six AI experiments, chosen as it entered 2026. Its answer was to protect the systems first and build with AI afterwards. The bank, Capitec, went on to adopt Claude across the business, and Anthropic's customer story quotes its Group CIO, Andrew Baker, summing up that groundwork: “We engineered all of Capitec’s backbone to be AI tolerant.”